Web search and tool search share a word in their names, yet these two Claude Platform tools look for different things. The web search tool searches the web and cites the results. The tool search tool has tools as its target: it discovers them and loads them on demand. The first word of each name tells a developer what is being searched.